**What the Speeda connector gives access to**

The Speeda connector, according to its listing in Claude's marketplace, opens up four categories of content. These are standardized company financials, industry and trend reports written by analysts, expert insights, and primary disclosures. Securities reports and timely disclosures are the two examples of primary disclosures that the listing gives. It also says that new data and features are added continuously.